**Staying on the community client for now**

Marguerite looks after a C# service that answers questions from members of a climbing gym. It was written against the tryAGI community-built client, which her project pulls in through a reference to the NuGet package `Anthropic`. She has no time this quarter to rewrite that code, yet she wants to keep her dependencies tidy.

She should change the package reference from `Anthropic` to `tryAGI.Anthropic`. The reason is that the `Anthropic` name has changed hands: from version 10 onward it is the official Anthropic SDK for C#, while versions 3.X and below were the tryAGI SDK. The community client now lives under `tryAGI.Anthropic`, so that is the package for any project that needs to continue using it. Moving her existing `Anthropic` reference up to version 10 or later would give her the official SDK instead of the client her code was written for.